An administrator who has just accepted a private offer for Claude Platform on AWS may not see the **HIPAA compliance** card in the Claude Console for a day or more. That card is tied to HIPAA readiness, which needs more than the active private offer: the organization must have no Zero Data Retention (ZDR) arrangement, and the person enabling it must sign in with the Admin role. If the card stays missing or a condition can't be met, the Anthropic sales team or the account representative is the contact.